# An annotated Python script for local memory

This script gives `claude-opus-5-6` a memory on the local disk through the Python SDK. The numbered comments are explained below it.

```python
import anthropic
from anthropic.tools import BetaLocalFilesystemMemoryTool   # 1

client = anthropic.Anthropic()
memory = BetaLocalFilesystemMemoryTool(base_path="./memory")  # 2

runner = client.beta.messages.tool_runner(                  # 3
    model="claude-opus-5-6",
    max_tokens=1024,
    messages=[
        {"role": "user", "content": "Remember that the team demo moved to Thursday."}
    ],
    tools=[memory],                                         # 4
)

final_message = runner.until_done()                         # 5
print(final_message.content)
```

1. `BetaLocalFilesystemMemoryTool` is a finished handler for the memory tool, so no storage code has to be written. It comes with the Python and TypeScript SDKs, and Python exposes it in `anthropic.tools`.
2. `base_path` names the directory that holds the memory files. The class creates the memory root before Claude makes its first call. If Claude's opening `view` of `/memories` finds nothing stored yet, the result is the directory list header plus one size-and-path line for the empty directory, and this counts as a normal answer rather than an error.
3. The call goes through `client.beta` because the tool runner and the memory helpers sit in the SDK's beta namespace. The memory tool itself requires no beta header and also works in an ordinary `client.messages.create` call.
4. The runner receives the memory object directly in `tools`. It then drives the loop, running each memory operation that Claude requests.
5. `until_done()` carries the exchange to its end and hands back the final message. Its `content` holds Claude's closing reply.